An energy company's data team has assembled a Git repository of plugins for field engineers and wants it hooked up to the company's Claude Enterprise organization. The platform developer would like to test the content first instead of connecting it and seeing what happens.

The Plugins API can check marketplace content before the marketplace is connected. It offers two validation endpoints:

```
POST /v1/organizations/plugin_marketplaces/validate_repository
POST /v1/organizations/plugin_marketplaces/validate_archive
```

He can add a validation call to the team's pre-launch checklist, authenticating with an Enterprise Admin API key. Marketplace validation is granted by the `read:plugins` scope even though the requests use `POST`. Validation is a check only: connecting the marketplace to its repository is a separate step, done afterward in claude.ai and not through the Plugins API.